# Worked Example: Checking Where a Skill Comes From

An engineer has been handed a Skill ID and wants to know whether the Skill was written by a platform user, published by Anthropic or brought in by a plugin. The `anthropic_beta_skill` data source in the public-beta Anthropic Terraform provider can report this.

```hcl
variable "skill_id" {
  type = string
}

variable "extra_betas" {
  type = list(string)
}

data "anthropic_beta_skill" "check" {
  skill_id = var.skill_id
  betas    = var.extra_betas
}

output "origin" {
  value = data.anthropic_beta_skill.check.source.type
}

output "last_updated" {
  value = data.anthropic_beta_skill.check.updated_at
}
```

The `skill_id` argument carries the skill's unique identifier, whose format and length may change over time. The `betas` argument is optional and could be left out. When present, its strings are sent in the `anthropic-beta` header on top of the `betas` configured on the provider, so they add to the provider's values.

The `origin` output reads `type`, a string nested inside the read-only `source` attribute. If it shows `"custom"`, the platform user authored the Skill and it is private to their workspace. A result of `"anthropic"` means that Anthropic published it as a shared, read-only Skill, whereas `"anthropic_example"` identifies one of Anthropic's published sample Skills. The fourth possibility, `"plugin"`, means that the Skill was resolved from an installed plugin.

The `last_updated` output reads `updated_at`, an ISO 8601 timestamp string for when the skill was last updated. Its counterpart `created_at` gives the creation time in the same format.